How much proof should an agent need before it raises a risk, and does telling it outright to consult the playbook make a difference? The first question can be tested by swapping "Flag any risk signal" for "only flag risks with multiple confirming data points". The second can be tested with "Always check the churn-signals KB before assessing health", KB meaning knowledge base. These system prompt experiments, called evidence threshold and playbook adherence, belong to the Account Intelligence Agent exercise in Anthropic's `anthropics/agent-sdk-workshop`.